A product manager has dozens of feature ideas and little time to mock them up before a team review. Eric Liu, a product manager at Notion, described his own version of that problem. He said that even with an early prototype on Claude Managed Agents, Notion saw 12 hours of prototyping work collapse into about 20 minutes. While prototyping new Notion features with the task board workflow, where starting a task invokes a Claude session, he had about 30 tasks and dragged all of them to start. He went to get a snack, came back and found all the prototypes made. He then tagged in a teammate, and they refined the same output together in Notion. The timings are Liu's report of Notion's experience.